**Experienced with tool loops, unsure about one thing: does the advisor tool's `max_uses` counter reset on every API call?**

Usually not. For the beta advisor tool in the Messages API, `max_uses` limits how often the executor model consults the advisor model in a whole turn, and one turn can stretch across several requests. A request belongs to the ongoing turn in two cases: it resumes after `pause_turn`, or its last message contains nothing but `tool_result` blocks. With `max_uses` at 3 and two consultations spent in earlier requests of that turn, one remains.

Resumable Messages, also in beta, are the exception. When you resume a turn with a resumption token, the cap is counted separately for each request, so the turn as a whole can exceed `max_uses` advisor calls.